**Q: With matter workspaces turned on in the privacy-legal plugin, I believe dpa-review stays out of other matters' files unless I allow it. True? And where does the memo go?**

True. The dpa-review skill in Anthropic's claude-for-legal repository tells Claude never to read another matter's files unless `Cross-matter context` is `on`. With matter workspaces enabled, it loads the active matter's `matter.md` for matter-specific context and overrides when reviewing a Data Processing Agreement (DPA). Outputs are written to the folder for that matter:

```
~/.claude/plugins/config/claude-for-legal/privacy-legal/matters/<matter-slug>/
```